**`user.*` and `system.*` event types on Amazon Bedrock**

The `user.` and `system.` prefixes mark eight event types in Managed Agents sessions on Amazon Bedrock (beta):

- `user.message`
- `user.interrupt`
- `user.tool_confirmation`
- `user.custom_tool_result`
- `user.define_outcome`
- `user.tool_result`
- `user.mcp_elicitation_response`
- `system.message`

These strings are values for the `types[]` filter of List Events. Sending `user.define_outcome` fails with a 400 error because Amazon Bedrock does not support outcomes. Filtering on `user.mcp_elicitation_response` also returns a 400 error if the service does not support MCP elicitation.